Vague names and overly generic names are two categories that Anthropic advises against when naming an Agent Skill. The vague group includes `helper`, `utils` and `tools`. The overly generic group includes `documents`, `data` and `files`. By comparison, `processing-pdfs` and `testing-code` are good examples for the `name` field, because the verb + -ing form describes the activity that the Skill provides.